**Once I switch the `cma-sandboxes` chart to `fqdnGke`, I get the hostname allowlist on top of the usual private-range blocking, right?**

No, the blocking doesn't carry over. In this Helm chart for Claude Managed Agents (beta), the default egress mode blocks private address ranges, the cloud metadata server, and the addresses in `egress.clusterCIDRs`. The `fqdnGke` mode, offered on GKE with Dataplane V2, has no list of blocked ranges at all. It permits whatever address a listed hostname resolves to. For that reason, put a host in `egress.fqdnGke.hosts` only when you trust its DNS.

The allowlist also leaves a gap in DNS itself: a sandbox in `fqdnGke` mode can still send data out inside its DNS lookups.